**`apiKeyHelper` in Claude Code**

`apiKeyHelper` is a Claude Code setting that runs a custom shell script and uses the API key the script returns. Claude Code reports two kinds of trouble with it. When the script needs more than 10 seconds to return a key, a warning notice in the prompt bar displays the elapsed time; if that notice shows up regularly, check whether the script can be optimized. When the script exits with an error, times out, or prints nothing, requests fail within three attempts with `Your apiKeyHelper script is failing`.